Background commands, monitors and wakeups in a Claude Code SDK session began ending on their own in version 2.1.333, released November 30, 2026. The trigger is the host having gone away while no subagent is still at work. Alongside this, stream-json output started to include `keep_alive` lines. Anyone who does not want that background work ended this way can opt out by setting `CLAUDE_CODE_PRINT_BG_WAIT_CEILING_MS=0`.